An amateur astronomer's meteor-counting project consists of a table of sightings, a settings file and one Python script. To get all of it in front of an agent, he has been gluing the three into a single text file with divider lines.

Claude Managed Agents (beta) mounts several files in one session, so the glue is unnecessary. Upload each file through the Files API, then give each its own entry in the `resources` array used when creating the session. In Python:

```python
resources = [
    {"type": "file", "file_id": "file_abc123", "mount_path": "/data.csv"},
    {"type": "file", "file_id": "file_def456", "mount_path": "/config.json"},
    {"type": "file", "file_id": "file_ghi789", "mount_path": "/src/main.py"},
]
```

Each path is rooted under `/mnt/session/uploads/`, and parent directories such as `src` are created automatically. A session holds up to 500 files. Amazon Bedrock sessions get their files without the Files API.